# Claude Tag: Claude inside the team workspace

Claude Tag is the product that places Claude in a channel of a team workspace such as Slack. After a team adds Claude to a channel, Claude follows the conversation there and keeps up with the whole team in real time. It is offered on Team and Enterprise accounts.

## Where the context comes from

Someone who uses Claude in a separate chat window has to carry context to it. That means leaving the team's discussion, copying what matters, pasting it for Claude and then switching back. Claude Tag makes those trips unnecessary. Claude is already present where the team works and has been following along, so nobody needs to assemble the background by hand.

The channel's conversation is only one of its inputs. Claude Tag can sift through everything that it has been given access to, which includes:

- chat history
- shared documents
- the team's connectors and tools

The boundary is the access that has been granted: Claude searches what it has been given.

## What Claude does with that context

Some of its work consists of finding and reporting. Claude can quickly answer questions, compile information from several sources and flag issues. Other work produces or alters something: Claude can draft entire documents, and it can make updates and changes directly in the team's tools.

Those changes leave a record. Claude Tag works from its own accounts, and it logs every change together with the person who asked for it. When Claude updates an item in one of the team's tools, the log therefore shows both the change and its requester.